Before shipping an agent that hands work to other agents in Claude Managed Agents, check three things. Status: no model has this outside beta. Platform: the Claude API, Claude Platform on AWS and Claude Models on Google Cloud (Anthropic managed) offer it, while Amazon Bedrock restricts it to the `coordinator` type without advisor models. Header: beta headers give access to features before they join the standard API, and the one required for multiagent orchestration is `managed-agents-2026-04-01`.